# How to fill the core Synopsis rows with the clinical-trial-protocol skill

These steps follow the instructions that the clinical-trial-protocol skill (in Anthropic's anthropics/healthcare GitHub repository) gives Claude for the Synopsis, the summary table that opens Section 1 of a clinical trial protocol.

1. **Summarize the study.** Keep the Study Description to 3-5 sentences. Include the study purpose, the population, the intervention(s), the comparator where applicable, the primary outcome and a hypothesis statement.

2. **List objectives as bullets.** Give 1 primary objective and 2-4 secondary objectives. Add 1-3 exploratory objectives if they apply.

3. **List endpoints as bullets.** Give 1 primary endpoint with its measurement timing and 2-5 secondary endpoints with timing, plus exploratory endpoints if applicable. For the objectives and the endpoints alike, the skill's instruction is "Must match Section 4 exactly".

4. **Describe who enrolls.** The Study Population row states target enrollment in the form N=X, the age range and health status (healthy volunteers vs patients). It then summarizes key inclusion criteria in 1-2 sentences and key exclusion criteria in 1-2 sentences.

5. **Describe where the study runs.** Under Description of Sites, say whether the study is multi-site or single-site, give the geographic location and estimate the number of sites.

6. **Give two separate durations.** Study Duration reports the enrollment period, the treatment/intervention period, the follow-up period and the total study duration, all in months. Participant Duration covers one person's time in the trial: a screening period of up to X days, treatment and follow-up periods in weeks or months, and total participation in months.